**Falling back on refusal when the provider lacks server-side support**

Not every API provider supports fallbacks on the server. For those that do not, the Anthropic Python SDK supplied a way to run fallbacks in the client instead, through its client-side fallbacks middleware. Where server support exists, the SDK handles server-side fallbacks on refusal. Both pieces were introduced on 2026-06-09, in version 0.108.0.